**Q: Consent screen for Claude Desktop's Google sign-in: Internal or External?**

It depends on whether the project and your users share a Google organization. For in-app Google sign-in from Claude Desktop on 3P (configured for third-party inference) to Claude Models on Google Cloud (Anthropic managed), configure the OAuth consent screen in the Google Cloud project that's set up for the service. Then choose a user type under **Audience**.

Select **Internal** if the project belongs to the same Google organization as your users. Otherwise, select **External** and add each user under **Test users**. A test user's sign-in expires after seven days. Google's Manage App Audience help page (https://support.google.com/cloud/answer/15549945) covers the other limits and how to publish the app. This sign-in method requires Claude Desktop 19.28495.1 or later.